Copying a fallback list from a client handler into a request breaks the build in C#. The line `Fallbacks = [new("claude-opus-4-8")]` is correct on `BetaRefusalFallbackHandler`, yet the Anthropic C# SDK's beta messages request rejects an unwrapped collection expression at compile time. An outer `new(...)` fixes it:

```csharp
Fallbacks = new([new("claude-opus-4-8")]),
Betas = ["server-side-fallback-2026-07-01"],
```

The wrapped version is the array form of server-side refusal fallback, a beta documented just for the Claude API and Claude Models on Google Cloud (Anthropic managed). Sonnet 5.5 and Sonnet 5.6 requests must name a permitted Sonnet model instead.